**A careful reviewer inside an otherwise ordinary session**

Sofía's team has a code-review subagent in Claude Code, defined in a markdown file. Everyday edits go well at the usual setting, but she wants reviews to be more painstaking. Before each review she raises the level for the whole session by hand, and she often forgets to lower it afterward.

Claude Code lets the effort level, which tells the model how many resources to spend, be attached to a single skill or subagent. Setting `effort` in the frontmatter of its markdown file overrides the effort level while that skill or subagent runs:

```markdown
---
effort: high
---
```

Sofía adds the `effort` line to the reviewer's frontmatter and stops toggling the session. The same field suits a simple skill, such as one that drafts commit messages, where she could choose `low`.